# How Claude Turns a Message Thread into a Researched Note

Claude reaches everyday tools and apps through the Model Context Protocol (MCP). A person who enables connectors for Messages and Notes gives Claude a direct path to both apps: it pulls context out of them and saves organized information back. The copying, pasting and switching between tools that such a job would otherwise involve drops away. For Messages and Apple Notes, these connections are extensions of Claude for Desktop on a Mac.

The workflow has three stages.

**Reading.** The user points Claude to a thread, and Claude locates the relevant conversation. It analyzes the exchange for key details, such as what kind of event is planned or which guests have dietary needs. A thread about a potluck might reveal a casual backyard setting, a couple of vegetarians and one gluten-free guest.

**Researching.** Those details steer a search of the web for fitting options, such as current recipes and reviews. This stage depends on Web Search, which should be switched on in the chat bar. People who have the new Claude experience will find no such toggle, because there Claude searches the web when doing so helps.

**Writing.** Claude saves the result as a structured note in the Notes app. In the potluck case, a text asking for dessert becomes a recipe plus a shopping list arranged by store section, with the baking aisle, dairy and condiments each in its own group. What Claude learned from the thread carries through to the note, which can include a small gluten-free version of the recipe for the guest who needs it.